The only key a florist marketplace had handy was its all-access one, so the developer gave that to an agent whose job is checking delivery status for a single order at a time. They expect the platform's protections to compensate.

They will not cover this. In Claude Managed Agents (beta), a script that the agent was tricked into running could send the key to an outside host, or use it to read every customer's orders. Vault-stored credentials, limited networking, and approvals for risky actions are the controls for that risk, but these settings do not limit what the key is permitted to do. Allowing only the order system's host still leaves the key usable on that host. The developer should go to the order system, the service that issued the key, and cut its permissions to what delivery lookups require.